**Two transcripts, one session ID: what Claude Code does**

When two saved transcripts share a session ID, Claude Code declines to pick a copy arbitrarily and resumes neither. This situation comes from copying a project directory under `~/.claude/projects`, which leaves the same ID in both places. The transcript exists, twice in fact, yet the message that `claude --resume <session-id>` prints in this duplicate-copy case is `No conversation found with session ID`.